A crystallographer reviewing a colleague's designs sees that the predicted binder deviates from the design model by 1.6 Å and asks whether that gap is normal.

It is within what real structures show. The thresholds reference of Anthropic's binder-gauntlet skill states that solved de novo complexes achieve roughly 1–2 Å RMSD (root-mean-square deviation) to their design models. Gainza et al. (Nature 2023) reported 0.8 and 2.0 Å backbone RMSD for two binder co-crystals. Pacesa et al. (2025) reported 1.7 Å for the BindCraft BBF-14 complex. Cao et al. (Nature 2022) reported 0.6–2.5 Å for five solved complexes.

Predictor and experiment agree to a similar degree. In Bennett et al. (2023), AlphaFold2 with target template plus initial guess reproduced 5 of 5 previously solved minibinder complexes to about 1–2 Å.